`az login` signs you in with the Azure CLI so that the default credential chain can find your account. It is one of two ways to resolve `ChainedTokenCredential authentication failed`, the error Claude Code shows on Microsoft Foundry when credentials don't load:

```bash
az login
```

The other way is to confirm that the `ANTHROPIC_FOUNDRY_API_KEY` environment variable is set.